You upload an input file for an agent, run the session, and later delete that session. The input file is still there afterward. Claude Managed Agents (beta) does not remove what you uploaded when a session is deleted, and the same holds for any memory store or vault. To finish the cleanup, delete the uploaded files, the memory stores, and the vaults separately from the session.